A first-year graduate student is drawn to a project whose key premise she rates at under 10% confidence, and she would not learn the answer for three years. The Risk Assessment and Assumption Analysis skill in Anthropic's Bio-Research plugin has a rule of thumb for this case: "If you have a risk level 5 assumption three years out, pick another project." Level 5 is the top of the skill's 1-5 scale and means very unlikely, at less than 10% confidence. For high-risk assumptions more generally, those at level 4 or 5, Phase 5 tells Claude to help develop mitigation strategies for each one. The strategies include moving high-risk tests earlier, testing multiple candidates in parallel, reframing the question, changing the biological system and adding complementary approaches.